**Q: Clicking Allow on every step in Claude in Chrome is wearing me out. Is there a middle option that doesn't switch off protection entirely?**

"Automatically approve" (Auto) is that option. In this permission mode Claude keeps working without stopping to ask about every step. It reviews each action for safety instead, checking for things like data exfiltration or prompt injection, and automatically blocks anything it determines to be unsafe.

You'll see fewer prompts than in "Manually approve," while the safety checks keep running in the background, and Claude still pauses to ask you when needed. Select Auto from the drop-down menu on the chat input; in the Cowork side panel it is already the default. No defense is perfect, so stay close and review what Claude does when the work involves money, messages sent as you, or important files.